**Q: We're a small firm trying to get more city and state business, and honestly none of us are technical. Is Civic IQ meant for people like us, and would we have to learn some query syntax?**

Civic IQ is aimed at companies that sell to US state and local government, so city and state business is its territory. Its listing in the Claude marketplace says it helps those companies "find and win public-sector work, from inside Claude." You ask in plain language, and Civic IQ searches its government data for you. That data covers solicitations such as RFPs (requests for proposals), agency contacts and vendor spend, among other things. You will need a Civic IQ account, and some features, including vendor spend, are part of paid plans.